A product manager at an online art-auction house is filling in a launch checklist with a row for each dependency's release stage. The planned agent would operate consignors' web portals and one desktop cataloging program. She wonders whether switching cloud vendor would get a version that is past its beta.

Switching would not change the entry. The browser and computer toolsets in Anthropic's Python and TypeScript SDKs, which let Claude work in a browser or on a desktop that the developer supplies, are in beta on every platform that supports them:

- Claude API
- Amazon Bedrock
- Claude Platform on AWS
- Claude Models on Google Cloud (Anthropic managed)
- Claude Models on Google Cloud (Google managed)
- Microsoft Foundry

The checklist row reads "beta" whichever of the six the team picks. To target a platform other than the Claude API, the code creates that platform's SDK client.